**Prompt and tool patterns in `prefix_diff.py --scan`**

`prefix_diff.py --scan` looks at prompt and tool code for timestamps and environment reads inside prompt builders, an opening message rebuilt from state, and tool lists mutated after session start. Any of these can alter what a `thinking` block's `signature` recorded on Claude API models with preserved thinking, such as Claude Mythos 5.1 and Claude Haiku 5.5. The hits come from regular expressions, so each needs reading and confirming through the pair diff of consecutive requests or the API's response.